**Deepgram in the Claude Cookbooks: an overview**

The Claude Cookbooks, kept on GitHub as anthropics/claude-cookbooks, collect code and guides that help developers build with Claude. One folder in the repository is devoted to an outside company. At the path `third_party/Deepgram` sits an entry titled "Deepgram <> Claude Cookbooks", whose README introduces the company and its tools.

That README calls Deepgram "a foundational AI company" and names four kinds of capability that it provides: speech-to-text, text-to-speech, text-to-text and language intelligence. Speech-to-text turns spoken audio into written words, and text-to-speech does the reverse. The README frames the purpose of all four as making data "readable and actionable by human or machines." These words are the README's own characterization of the company.

The hands-on material that the README points to is a single notebook, the Pre-Recorded Audio Notebook. With it, a developer can transcribe audio that has already been recorded, using Deepgram to produce the transcript. Of the four capabilities that the README lists, the notebook's stated job corresponds to the first one, the conversion of speech into text.

A reader who opens the cookbook looking for Deepgram therefore finds two things together in `third_party/Deepgram`: a short statement of what Deepgram offers, and a notebook for trying out its transcription on pre-recorded audio.